Midway through long sessions, a coding agent on the Claude API needs to gain a tool, receive a new operator instruction, or reason harder. Editing the top-level request each time invalidates its prompt cache.

All three changes have a cache-preserving form built on one idea: move the change into a system message inside `messages[]`, after the cached prefix. Availability is separate for each. On Claude Opus 5.6, for example:

- Adding or removing tools uses `tool_addition` / `tool_removal` blocks, behind the beta `mid-conversation-tool-changes-2026-07-01` or `inline-tools-2026-09-15`.
- New instructions use a `{"role": "system", "content": "..."}` message, with no beta header.
- Effort uses a system message carrying `output_config`, behind `mid-conversation-output-config-2026-07-01`.

Model lists differ as well. Claude Opus 4.8 supports the tool and instruction forms but is not among the models for the effort form, so each must be checked individually.